**Q: I've been going back and forth on whether to use keyword search or embedding search for my RAG app. Do I really have to pick just one?**

You can use both. A hybrid search strategy for a RAG (retrieval-augmented generation) pipeline sends the user's question to semantic search and lexical search in parallel, then merges the two sets of results. The Claude Academy course "Claude with Amazon Bedrock" illustrates this with a question about incident "INC-2023-Q4-011": the question runs through both searches side by side, and their results are combined afterward. Semantic search contributes conceptually related content found with embeddings, lexical search contributes exact keyword matches, and the merged list has better overall relevance.